**Q: I supervise graduate students, and my worry about AI tools is that they flatten hard material and agree with whatever you say. What does Anthropic claim about Claude on that front?**

On its higher education page, Anthropic describes Claude as "built for university rigor." The claim is that Claude engages with complexity without simplifying it away, whether the work is synthesizing sources for a literature review or working through a problem. On the question of agreeableness, Anthropic says Claude pushes back and asks follow-up questions. It also says Claude helps users develop arguments they couldn't have reached alone.